Workload Identity Federation is the authentication method to set up when Claude Managed Agents (beta) code calls the Claude API from CI or from a server with an identity provider. It takes the place of the CLI sign-in in those settings. For local development, the recommendation is to sign in with `ant`, Anthropic's command-line tool:

```bash
ant auth login
```